Why would a span from the Anthropic TypeScript SDK fail to appear beneath the application span that surrounds the call? One item to check is the context manager. Parent-child nesting between your OpenTelemetry spans and the SDK's spans depends on one being registered, separately from the tracer provider. Take `context` from `@opentelemetry/api`, take the class from `@opentelemetry/context-async-hooks`, and hand an `AsyncLocalStorageContextManager` instance to `setGlobalContextManager`:

```typescript
context.setGlobalContextManager(new AsyncLocalStorageContextManager());
```